Wispr Flow's Claude marketplace listing gives three example situations for its integration: recapping a standup, prepping for a 1:1 (a one-on-one meeting), and chasing down a decision from three weeks ago. In each case, the listing says, Wispr Flow gives Claude the context to help. Readers who want to get started with Wispr Flow are directed to wisprflow.ai.